**Q: So with Limble connected to Claude for Manufacturing, our technicians still update the work orders themselves?**

Yes, plan on that. According to the access-ladder reference in the plugin's custom-connector skill, write scope for closing out or updating work orders isn't confirmed in Limble's public setup guide. The connection to Limble's hosted MCP (Model Context Protocol) server should therefore be planned as read-only, and the reference says to state that ceiling up front. It is also the reason that the plugin's `breakdown-diagnosis` skill produces a draft for the technician to apply instead of updating the ticket itself. Should write access turn out to be available, the reference counts that as "an upgrade, not a redesign."